Step three of Claude API user profile setup is conditional. It applies if you offer zero data retention (ZDR) in promptable offerings on certain models to your end customers, the customers who use Claude through your product or platform. You accept terms that cover their traffic, and then you check which end customers are eligible and split your traffic into workspaces. You can start this step before finishing the other two, which are creating profiles and sending their IDs, and checking that requests carry an ID.